If you want a Claude Code plugin to draw panes or to express its lifecycle hooks as JavaScript functions, the component that does this is a hooks module, which is also able to add commands. Including one gives the plugin a special name: it becomes a mod. Claude Code ships with some mods already built in.